**`redacted_by` on a memory version**

`redacted_by` names who redacted a memory version in a Claude API memory store (beta), and it is `null` when the version has not been redacted. In practice the value is always one of three actor types: `api_actor` (a direct API caller identified by key), `user_actor` (a human user) or `service_account_actor` (a workload authenticated as a service account). Agents do not have a redact capability.

```json
{ "redacted_at": null, "redacted_by": null }
```